Rung 1 is the top of the hours ladder in the `quote-build` skill of Anthropic's Claude for Manufacturing plugin. It is a routing for the part and for the revision being quoted, cited by file and row or record. A routing that records no revision remains usable, labelled "routing revision not recorded — confirm it is current for Rev X". A routing for another revision is superseded: the internal sheet shows it with a label such as "Rev 1 routing — superseded, not used", and it is never priced from at any rung.